**When Claude Code can skip the read before an overwrite**

Jupyter notebooks and files seen only in part, marked by a `PARTIAL view` notice, are among the files Claude must read before overwriting on every model in Claude Code. Otherwise, models apart from Claude Opus 4.6, Claude Haiku 4.5, and older ones may skip the read, provided the Read tool is available and reading would trigger no permission prompt. A file outside the working directories might still need reading first. These rules govern the Write tool.